`frontmatter`, a field of each `skills/list` entry in the MCP Skills Extension (SEP-2640, Final, created 2026-04-23), is the YAML frontmatter of the skill's `SKILL.md` rendered verbatim as a JSON object. It holds every field the author wrote. `name` and `description` always appear because the Agent Skills specification requires them, while `license`, `metadata` and other fields pass through unchanged. A host can therefore build its skill registry from the listing, with no fetch of each `SKILL.md`.

```json
"frontmatter": {
  "name": "refunds",
  "description": "Process customer refund requests per company policy",
  "license": "Apache-2.0"
}
```